Whether a scientist may share something with Claude or another AI tool is decided by their institution, their funders and their data agreements. Those rules may be stricter than anything the provider publishes. A different question, what the provider does with material once it is shared, is the one that the tool's privacy policy answers. AI Fluency for Scientists (beta) on Claude Academy draws this distinction in its privacy policy lesson.